**Worked example: two routes from a new rule to a tracked gap**

Suppose a compliance lawyer has finished setting up the regulatory-legal plugin from Anthropic's claude-for-legal repository, and the policy library, meaning the company's internal policies, has been indexed. A regulator issues a new rule. News of it can enter the plugin in two ways.

*Route one: the agent notices it.* The plugin's `reg-change-monitor` agent watches the regulatory feeds. When a change matches something in the lawyer's policy library, the agent flags it for a gap-check.

*Route two: the lawyer pastes it in.* The lawyer might instead read about the rule in a newsletter. The feed configuration that `/regulatory-legal:cold-start-interview` adds to the config contains this line:

```markdown
**Manual entry:** Enabled — paste any regulatory development to trigger diff + gap tracking.
```

Because manual entry is on, pasting the text is enough to trigger the diff and the gap tracking, with no feed subscription required.

Two commands then serve the lawyer's next questions. To learn what the rule touches, the lawyer uses `/regulatory-legal:policy-diff`, which diffs a regulatory change against the policy library. The result shows which internal policies the rule impacts and what in them needs updating.

To see what remains outstanding, the lawyer runs `/regulatory-legal:gaps`, the open gaps tracker. It lists what has been flagged and not yet closed across the portfolio, with an owner and a deadline.

The plugin's README states that every output is a draft for attorney review and not a legal conclusion, so the lawyer still reviews, verifies and decides.